An accountant at a flight-delay notification startup reconciles token usage for a bot on Claude Haiku 4.5 that uses thinking and a flight-status tool. She counts only the sentences travelers read, and her numbers fall short.

The Claude API counts more than visible text. In the turn where Claude requests the tool, and again in the turn that delivers the `tool_result`, all input and output components count toward the context window, and all output components are billed as output tokens. That includes the thinking and the tool use request.

One thing changes when the traveler sends a new `user` message. On models that strip previous thinking blocks, including Claude Haiku 4.5, the previous thinking tokens stop counting toward the context window. Every other earlier block still counts, as does the new thinking block in the current `assistant` turn.